**Common validated instruments in the clinical-trial-protocol skill**

The clinical-trial-protocol skill in Anthropic's anthropics/healthcare repository lists common validated instruments for efficacy assessments. They are examples, to be chosen as appropriate for the indication:

- Quality of life: EQ-5D-5L, EORTC QLQ-C30, SF-36
- Symptom scales: disease-specific scales
- Functional assessments: Karnofsky, ECOG, Barthel Index
- Cognitive assessments: MMSE, MoCA
- Imaging criteria: RECIST v1.1 for solid tumors, Lugano for lymphoma